A team builds a coding helper that runs shell commands, edits files, keeps notes between sessions and looks things up online. They plan to call Claude through their AWS account and are sorting out which of those abilities carry over.

On the `bedrock-mantle` endpoint of Claude in Amazon Bedrock, which serves the Messages API, tool use is supported. That includes the Bash tool, the Text editor tool, the Memory tool, the Computer use tool and the Browser use tool. Shell commands, file edits and notes therefore each have a matching tool.

The server-side tools are the gap. Code execution, web search, web fetch and advisor are not available on `bedrock-mantle`, so the online lookup cannot be built on the web search or web fetch tool. The team should drop those four tools from any design for this endpoint.